**Extra tools switched on for a single session**

A product analyst, short on time, enables web tools and an MCP server for just one run of an agent. The operator wonders whether such a one-off change gets past the network limits.

The openshell-policy design in anthropics/claude-quickstarts, for Claude Managed Agents sessions whose tools run in NVIDIA OpenShell sandboxes, covers this in its threat model. If a session creator turns web tools or MCP servers on for one session, `admit` reads the resolved agent and refuses.

Timing limits the check. It applies when a work item is admitted. A change made after the work item was admitted is not caught until the next work item. So the analyst's run is refused if the tools were on at admission, while a later change stands until the next one arrives.